Label-only decisions with no extracted text reaching the AI security server require closing two paths in Claude Enterprise Inference hooks, whose file checks are in beta. File frames stay free of bytes and text by default. Prompt frames are sent by default and can carry text from an allowed file. Closing the second path removes coverage: prompts from members, tool calls and text that an app puts in a message all go unchecked by the server. The settings are **Send file content**, left off, and **Check prompts and tool calls**, turned off. The latter can't be turned off on a HIPAA-ready Enterprise plan or by a few other organization types.